**Q: If Claude pulls a document in by itself, or it arrives by email, that still counts as an upload for screening, doesn't it?**

Don't count on it. File checks, in beta for Claude Enterprise, send your AI security server the details of files that a member uploads on claude.ai. Content that arrives another way isn't checked, or isn't always checked:

- files that Claude fetches or sends through a connector
- files that Claude moves from a linked computer
- text that syncs from a connected source, such as Google Drive
- files from Slack, Microsoft Teams, Discord or email
- meeting content

A connector file is covered when the member attaches it and it is stored as a file, such as an image.